**I'm doing weeks of case prep with Claude and my chats are scattered everywhere. Is there a way to keep it together so the feedback builds on itself?**

Create a Project in Claude, call it something like "Case Practice," and keep all of your case work there. Having everything in one Project lets you compare across cases and see how you progress over time.

Memory in Projects adds to this. With it, Claude can remember and track your level of understanding, which allows more targeted feedback. For example, Claude can point out which concepts or frameworks you often struggle with.